**`/artifact-diagramming` in Claude Code**

The bundled skill `/artifact-diagramming` loads diagramming guidance for Claude to follow in artifacts. A bundled skill ships with Claude Code and is a prompt handed to Claude. The guidance covers three things: when a diagram helps, what to draw, and how to write inline SVG that stays legible in light and dark themes. It needs Claude Code v2.1.221 or later and is offered in some sessions that have artifacts.